# How to schedule a deployment with the Anthropic Terraform provider

A deployment, managed by the `anthropic_beta_deployment` resource of the Anthropic Terraform provider (public beta), binds an agent to what it needs to run autonomously. The optional `schedule` block makes it run on a timetable.

**Step 1. Add the `cron` attribute.** Once a `schedule` block is present, `cron` is required inside it. You set `expression` and `timezone` there. Two further attributes, `last_run_at` and `upcoming_runs_at`, are read-only.

**Step 2. Write a five-field expression.** The `expression` is a POSIX cron expression whose fields are, in order, minute, hour, day-of-month, month and day-of-week. The value `"0 9 * * 1-5"` means weekdays at 9am. Day-of-week accepts 0 to 7, and Sunday can be written as either 0 or 7.

**Step 3. Remove extended syntax.** Seconds fields and year fields are not supported. The special characters `L`, `W`, `#` and `?` are unsupported as well, and so are predefined shortcuts such as `@daily`. To run every day at 9am, write `"0 9 * * *"`.

**Step 4. Set the timezone.** Give `timezone` an IANA identifier such as `"America/Los_Angeles"` or `"UTC"`. The value is validated against the IANA timezone database. The schema lists `timezone` among the optional attributes, but its description begins with "Required.", so include it.

The finished block for a weekday morning run looks like this:

```terraform
schedule = {
  cron = {
    expression = "0 9 * * 1-5"
    timezone   = "America/Los_Angeles"
  }
}
```